**Q: Is SPIRE federation with the Claude API a Kubernetes-only thing? We have VMs and bare metal on SPIRE, plus one cluster that has no SPIRE at all.**

It isn't tied to Kubernetes. SPIRE-based Workload Identity Federation (WIF) with Anthropic applies wherever SPIRE Agent runs, which covers Kubernetes pods, virtual machines and bare-metal hosts. Your VMs and physical hosts can use JWT-SVIDs, the signed JWT identity tokens SPIRE issues, just as pods do.

The cluster without SPIRE has a different option. Its workloads can authenticate with the cluster's native projected service-account tokens through WIF with Kubernetes, so you don't have to install SPIRE there to federate with Anthropic.